`UnsupportedProtocolVersionError` in Model Context Protocol (MCP) revision `2026-07-28` is a JSON-RPC error whose code is `-32022`. Its `data` object has a `supported` list, holding the protocol versions the server implements, and a `requested` value, holding the version the client asked for. In this example the client requested `1900-01-01` from a server that offers two other versions:

```json
{
  "jsonrpc": "2.0",
  "id": 1,
  "error": {
    "code": -32022,
    "message": "Unsupported protocol version",
    "data": {
      "supported": ["2026-07-28", "2025-11-25"],
      "requested": "1900-01-01"
    }
  }
}
```